**Does each project or API request get its own free quota for Claude code execution, or is it shared?**

The allowance belongs to the organization. Each organization receives 1,550 free hours of code execution tool usage per month. Once those hours are used, additional time costs $0.05 USD per hour, per container, so 100 extra hours on one container come to $5.

These figures describe time-based billing, which applies when a Claude API request uses the code execution tool without `web_search_20260209` (or later) or `web_fetch_20260209` (or later). With one of those web tools in the request, code execution calls carry no charge beyond standard input and output tokens. Execution time is tracked separately from tokens, and it has a 5-minute minimum.